**The terminal frame of `doc-mock` in html-plan**

`frame="terminal"` gives an html-plan `doc-mock` (a rendered mockup) a dark mono surface. It offers the helpers `<b>` and `.dim .g .r .y .b .m .o .inv .box`, and it should be kept to `w` ≤ 480, about 55 columns. It suits a behaviour whose output is text, such as a CLI, a log or a generated file; a `doc-code` of the output is the alternative.

```html
<doc-mock frame="terminal" title="postbox" w="470"><template><span class="dim">></span> postbox send --at "mon 8:00"
<span class="g">✓</span> Scheduled for <b>Mon 8:00</b></template></doc-mock>
```